Claude Sonnet 5.5 (`claude-sonnet-5-5`) accepts two values of `thinking.type` in the Messages API. `"adaptive"` is one, and it matches the default when the field is absent. `"between_tools"` is the other: it turns off up-front thinking, and every other Claude model answers it with a 400 error. On Sonnet 5.5 it works at `low`, `medium` and `high` effort, while `xhigh` or `max` returns a 400 error. The types `"disabled"` and `"enabled"` both fail with a 400 error on this model.

```json
{"type": "between_tools"}
```